**Scanning (plugin bundle status)**

**Scanning** is the status that the Claude directory's developer portal shows when a plugin bundle has been submitted and its security scan is either waiting to start or running. Anthropic acts next, and the developer has nothing to do. If a scan attempt fails on Anthropic's side or on GitHub's side, the directory retries it.